While building a coding tutor in TypeScript, Farid tried to switch Claude's response style by placing `outputStyle` right next to `systemPrompt` in his `query()` options. That is the wrong level.

In the TypeScript Claude Agent SDK, `outputStyle` is not a top-level `Options` field. An output style, a saved set of instructions that changes Claude's role, tone, and output format, is selected through `settings`. Farid can set it inside the inline `settings` object passed to `query()`:

```typescript
import { query } from "@anthropic-ai/claude-agent-sdk";

const options = { settings: { outputStyle: "Explanatory" } };

for await (const message of query({ prompt: "Refactor this loop", options })) {
  console.log(message);
}
```

Alternatively, he can point `settings` at a settings file that sets `outputStyle`. Output styles load when `settingSources` includes `'user'` or `'project'`, so an explicit list should contain the level he needs.